The CORS and CSP troubleshooting page belongs to the Cobrowse SDK skill in the partner-built Zoom plugin, a Claude plugin for planning, building and debugging Zoom integrations that is kept in Anthropic's knowledge-work-plugins GitHub repository. The page covers browser integrations and gives three checks. The first is to allow the required Zoom domains in the Content Security Policy (CSP). The second is to avoid blocking SDK/script origins. The third is to validate iframe embedding and cross-origin constraints.